**I've built a `DocumentBlockParam` called `doc`. What's the Java call that gets it into a Claude message together with my instruction?**

Wrap each piece as a `ContentBlockParam` and add them as one user message. In the Claude Java SDK, `ContentBlockParam.ofDocument(doc)` wraps the document and `ContentBlockParam.ofText(...)` wraps a `TextBlockParam` holding your instruction. The list goes to `.addUserMessageOfContentBlockParams(...)` on the `MessageCreateParams` builder:

```java
import com.anthropic.models.messages.ContentBlockParam;
import com.anthropic.models.messages.TextBlockParam;

.addUserMessageOfContentBlockParams(List.of(
    ContentBlockParam.ofDocument(doc),
    ContentBlockParam.ofText(TextBlockParam.builder().text("Summarize this").build())))
```

The result is a single user turn with two content blocks: the document, followed by the text "Summarize this". These types come from `com.anthropic.models.messages`, the package used with the non-beta `client.messages()` path.